**Google Cloud (Anthropic managed) endpoint for the Claude Messages API (curl)**

Google Cloud (Anthropic managed) exposes the Claude Messages API on the host `claude.googleapis.com`. The URL path contains the Google Cloud project and the workspace ID and ends in `/invoke/v1/messages`. Authentication is a bearer token printed by the `gcloud` command line tool. The request also sends the `Content-Type` and `anthropic-version` headers.

```bash
curl https://claude.googleapis.com/v1/projects/$ANTHROPIC_GOOGLE_CLOUD_PROJECT/locations/global/workspaces/$ANTHROPIC_GOOGLE_CLOUD_WORKSPACE_ID/invoke/v1/messages \
    -H 'Content-Type: application/json' \
    -H 'anthropic-version: 2026-10-21' \
    -H "Authorization: Bearer $(gcloud auth application-default print-access-token)" \
    -d '{
          "max_tokens": 1024,
          "messages": [{"content": "Hello, world", "role": "user"}],
          "model": "claude-opus-5-5"
        }'
```